Engineers at a logistics firm keep seeing a warning when they open remote Code sessions on certain servers: the sandbox could not start, and the session runs anyway. Their platform lead, Kwame, would rather those sessions not run.

In Claude Desktop on 3P, the enum key `sshHostSandboxUnavailable` (since version 6.28899.2) decides what happens when the sandbox cannot start on an SSH host. By default sessions run without the sandbox and with a warning, which corresponds to `warn`. Setting `refuse` stops new SSH sessions where the sandbox cannot start, and it stops all of them on Windows hosts, so Kwame first checks who depends on a Windows server.

The key's protection is narrow. It does not protect against the host's account, repository settings, hooks, MCP servers, `!` commands or approved terminal commands.